**Test plan: thinking strips in a Python harness for Opus 5.5**

Opus 5.5 has preserved thinking: the Claude API checks every replayed `thinking` block against the conversation that produced it. This harness compacts on the client and keeps a verbatim tail of recent turns. Those retained turns must lose their `thinking` and `redacted_thinking` blocks while keeping text and tool calls. The function under test is the harness's own:

```python
def outgoing(messages, boundary):
    out = []
    for i, m in enumerate(messages):
        if i < boundary and m["role"] == "assistant" and isinstance(m["content"], list):
            kept = [b for b in m["content"]
                    if b["type"] not in ("thinking", "redacted_thinking")]
            m = {**m, "content": kept}
        out.append(m)
    return out
```

1. **Content.** Assistant turns older than the compaction `boundary` go out with no thinking, and their text and `tool_use` blocks are unchanged.
2. **Determinism.** The strip depends only on the stored compacted transcript, so two calls produce the same bytes, and so does a call after a restart.
3. **Marker.** The harness re-derives transcripts from a store that still holds the original thinking. Assert that `boundary` comes from a recorded marker, which is what gives the same result each time.
4. **Retry scope.** Simulate a 400 on one block. The retry drops that block and all later thinking.
5. **Retry exception.** Repeat with a history containing a `role: "system"` message, then with two consecutive same-role messages. Both retries must carry no thinking blocks at all.
6. **Persistence.** The request after a retry sends the same stripped history and none of the refused blocks.
7. **No restoration.** A removed block never returns, since putting it back invalidates the thinking produced while it was gone.